**Who can create the key for Claude's Analytics API?**

*I'm an admin and figured I could generate a key myself to pull our Claude Tag spend, since admins manage settings anyway. Where do I do that?*

Being an admin isn't sufficient. The Analytics API, which reports your organization's Claude Tag spend, needs an API key with the `read:analytics` scope, and only the organization's primary owner can create that key. The primary owner does it at `claude.ai/admin-settings/api-access`. Check your plan as well, because the Analytics API is available to organizations on a Claude Enterprise plan. If you are on Enterprise, ask the primary owner to create the `read:analytics` key, then send it in the `x-api-key` header when you call the API.